To see which standing instructions a workflow handed to one of its workers, look at the thread that worker ran in. Dynamic workflows in the Claude Managed Agents beta can define agents of their own, each running in a thread with a separate conversation history. For such a workflow-defined agent, the system prompt is readable on the thread's `agent`, in the field named `system`.